`variance-analysis` is a skill in the Finance plugin for Claude. It decomposes financial variances into drivers and presents them with narrative explanations and waterfall analysis. The plugin's marketplace listing recommends it for analyzing budget vs. actual figures, period-over-period changes, and revenue or expense variances. Qualified financial professionals should review its outputs before use in reporting or filings.